**A key cleanup script after an upgrade**

An IT administrator at a design agency wrote a quarterly script that inventories the organization's Anthropic keys and removes old administrative ones. She built it on version 2.20.0 of Anthropic's `ant` command-line tool and now plans to move to 2.23.0.

The inventory relies on API key features from 2.20.0, released on 2026-12-14. That version added filtering the API key list by type and principal, listing Admin API keys, and a `key_type` field. It also added reading, updating and deleting Admin API keys.

The removal step is the problem. One week later, version 2.23.0 (2026-12-21) removed the endpoint that deletes Admin API keys. That release named only the delete endpoint as removed. She should take the Admin API key deletion out of the script before upgrading, while keeping the steps that list, filter, read and update.